`msg_type: 2` is the handshake response on the Zoom RTMS signaling WebSocket, as documented in the RTMS lifecycle guide of the partner-built Zoom plugin in the anthropics/knowledge-work-plugins repository. It answers the signaling handshake request (`msg_type: 1`). A `status_code` of 0 means success, and the message then holds the media server URL at `msg.media_server.server_urls.all`. Any other status code is a failed handshake, which the guide's example logs.

```javascript
case 2:  // Handshake response
  if (msg.status_code === 0) {
    // Extract media server URL
    const mediaUrl = msg.media_server.server_urls.all;
    connectToMediaServer(mediaUrl);
  } else {
    console.error('Handshake failed:', msg.status_code);
  }
  break;
```